The `POST /webhook` route in the Zoom plugin's minutes-calculation guide (anthropics/knowledge-work-plugins) is an Express handler for real-time Video SDK usage tracking. It reads `event` and `payload` from the request body, switches on four events (`session.started`, `session.ended`, `session.participant_joined` and `session.participant_left`), passes the payload to the matching handler function, and replies with HTTP 200.

```javascript
app.post('/webhook', express.json(), (req, res) => {
  const { event, payload } = req.body;
  
  switch (event) {
    case 'session.started':
      handleSessionStarted(payload);
      break;
    case 'session.ended':
      handleSessionEnded(payload);
      break;
    case 'session.participant_joined':
      handleParticipantJoined(payload);
      break;
    case 'session.participant_left':
      handleParticipantLeft(payload);
      break;
  }
  
  res.status(200).send();
});
```